**Answering Zoom's check of an endpoint address**

While setting up notifications for a nonprofit's volunteer training calls, Rafael receives a request from Zoom that is not a meeting update at all. It holds a token, and he is unsure what to send back.

This is the `endpoint.url_validation` event. The `handleWebhook` pattern in the Zoom plugin for Claude, from the guide "Meeting + Webhooks + OAuth Refresh Orchestration", handles it at the top of the function:

```ts
if (req.body?.event === 'endpoint.url_validation') {
  const plainToken = req.body.payload?.plainToken;
  const encryptedToken = crypto.createHmac('sha256', secret).update(plainToken).digest('hex');
  return res.json({ plainToken, encryptedToken });
}
```

The handler takes `plainToken` from the payload and computes `encryptedToken` as the HMAC-SHA256 hex digest of that token, using the secret. It replies with JSON containing both values. In this pattern the branch runs before signature verification and returns immediately, so a validation event never reaches the signature check or the queue that regular webhook events pass through.